**I'm curious about the reasoning here. Why would Anthropic connect a coding tool to a chat app like Slack?**

Anthropic's explanation, given when it announced the Claude Code and Slack integration on December 8, 2025, was about where information sits. In its words, "The critical context around engineering work often lives in Slack, including bug reports, feature requests, and engineering discussion." The integration was built around that observation: since a bug is often reported, a feature requested or a problem discussed in Slack, Anthropic made it possible to delegate the task to Claude Code from there and move the conversation's context into the coding session.